**Q: Hey folks, one of our devs added a GitHub event trigger while filling in the scheduled task form, and I can't find the runs in the Compliance API. Did we break something?**

Probably not. Adding a GitHub event trigger in that form creates a Claude Code cloud scheduled task. Adding a repository or an API trigger does the same, and those three are examples, not necessarily the only ways.

The kind of task decides coverage. The Compliance API's remote session list, which Claude Enterprise organizations use to find cloud sessions, returns cloud runs of Cowork scheduled tasks but leaves out most runs of Claude Code cloud scheduled tasks. A Claude Code run can still show up if it belongs to a project in the new projects experience.